Some guidance should apply in every session: the company's identity and structure, the tone to use when writing for customers, or a requirement to cite the originating document each time internal material is quoted. Claude Enterprise carries this kind of standing fact and standing rule through organization instructions. The guidance is always on and is added to members' conversations with Claude, but only on the surfaces that support the feature.